**Inference hooks, tool call frame denied mid-response. What happens to the tools and to the text already sent?**

All of the tool calls are stopped, and the response ends with the same error as a denied prompt, including your `deny_reason`. Text delivered before the first tool call is not taken back.

In Inference hooks, available only to Claude Enterprise organizations, a tool call frame is the request your AI security server receives about tool calls. It takes the same verdict body as a prompt, HTTP 200 with JSON, and every verdict rule applies unchanged. Returning `{"action": "allow"}` lets the tool calls run and the response continue. A `deny` covers the calls together, stopping all of them.